**Q: How does the Long-Horizon Coding Agent Demo notice it has hit an unrecoverable error?**

It uses string matching on tool output. In Anthropic's archived riv2025-long-horizon-coding-agent-demo repository, the check lives in the function `_detect_completion_signal()` in `claude_code.py`. The repository's onboarding guide names three strings that this function treats as terminal conditions:

- "prompt is too long"
- "JSON buffer size"
- "image size error"

When one of those phrases turns up in the output of a tool, the agent has detected an error condition that counts as terminal. Anyone studying how this demo, an autonomous agent that builds full-stack apps from GitHub issues, recognizes these failures should start with that function.